An auditor-style teammate at a bike-sharing company should be able to look at Claude's Slack configuration through Terraform, while the release job has to change it. The developer setting this up needs to know which credential to issue and where to put it.

Anthropic's Terraform provider manages Claude Tag, Claude's Slack settings, with an Enterprise Admin API key. The provider reads the key from an environment variable:

```bash
export ANTHROPIC_API_KEY="your-enterprise-admin-api-key"
```

The key always needs the `read:claude_tag` scope. Applying changes takes `write:claude_tag` in addition, so the release job's key must carry both scopes. The key alone isn't enough: the Claude Tag API prerequisites must also be met, and the provider needs the organization's ID in `organization_id`. The Claude Tag API is in beta and open only to Claude Enterprise organizations.